# Design note: a voice agent on the Claude API

**Goal.** A caller notices silence, so this agent is judged on time to first token (TTFT), the delay before any response appears, at the 90th percentile.

**Reference point.** In the Claude Cookbook "Latency Optimization on the Claude API" (November 2, 2026), a phone line with a 95% quality bar was best served by Opus 5.5 at low effort with fast mode. On that synthetic workload it reached a p90 TTFT of 0.65 seconds, answered 98.8% of tasks correctly and cost $0.069 per task.

**Why the chat configuration is not reused.** The same eval gave a chat agent the same model, effort and speed, but a different loop, since chat was scored on the whole task and the phone line on its first token. No configuration is fastest everywhere, so the voice agent's loop is tuned on its own measure.

**Input handling.** Each call carries as few input tokens as possible. The static prefix is stored with prompt caching so it is not processed again on every call. Where calls arrive in bursts, the cache is pre-warmed. Message threads, which avoid resending the conversation, are the lever for conversations that grow long or contain many images.

**Thinking on the first call.** The first call should not think. The available controls are:

| Model | Control |
|---|---|
| General lever | Lower effort |
| Sonnet 5.5 | `between_tools` |
| Haiku 5.5 | Thinking off |